**Keeping Claude Desktop's policy in force after removing an organization from managed settings**

The policy that Claude Desktop passes to its sessions, including the sandbox for Code sessions, can stop applying if an admin deletes too much while taking the organization out of Claude Code's managed settings. The risk exists on a computer, SSH host, or WSL distribution that still has some other managed setting and where Claude Desktop runs sessions on the organization's provider. There, Claude Code ignores that policy by default without `"merge"`, so the admin leaves `parentSettingsBehavior` untouched. On other machines, the admin deletes `parentSettingsBehavior` if it was added for the Enterprise Admin Console.